A student has finished a course project and wants to leave nothing running or lying around. The project used the NVIDIA OpenShell quickstart for Claude Managed Agents from `anthropics/claude-quickstarts`.

Cleanup begins by stopping every `start.sh`, the script that runs the poller, with Ctrl-C. Once no session is live, he deletes the sandboxes:

```sh
openshell sandbox delete $(openshell sandbox list --selector app=shs-openshell --names)
```

Several things survive that command, his to keep or remove. The agent and the environment remain, and they are archived in the Console. The session remains too. So does the Docker image, which this removes:

```sh
docker rmi shs-openshell
```

The last item is the environment key, the credential he minted in the Console and pasted into `.env`. It should be revoked in the Console once he is done with it.